**Q: What's T-Mix, and what does Claude have to do with it?**

A: T-Mix is a T-Mobile offering that gives customers more freedom to personalize their wireless plans and to choose the benefits that matter most to them. Anthropic's December 17, 2026 article about T-Mobile's use of Claude said T-Mix launched nationwide on November 5 and called it a significant evolution in how the company delivers plans and benefits. Claude's part was in building it. According to the article, T-Mobile brought T-Mix to life in just a few months, with Claude helping engineers work across complex systems and accelerate development.